**Q: Why does the ai-governance-legal plugin treat non-lawyers differently? It feels like a standard liability disclaimer.**

The setup interview says outright, "This isn't a disclaimer." The cold-start interview for ai-governance-legal, a plugin in Anthropic's claude-for-legal repository, explains its handling of non-lawyers as a line between two kinds of work. On one side is what the plugin is good at: research, organization and structure. On the other is licensed legal judgment about your specific situation, which the interview says a tool can't give you. It adds a cost argument as well: "A few hours of a lawyer's time at the right moment is usually cheaper than the mistake."